**Getting help with a draft, short or long**

A novel, a screenplay, an email, and a text message differ greatly in length, form, and style, yet a person who wants help drafting any of them can use the same tool. That tool is Anthropic's Claude, whose writing help spans formats and styles rather than being tied to a single kind of document.